"What do I have to line up first?" asks a contractor hired to get a furniture-assembly help bot's Claude activity into the client's monitoring tool. The client has given him the developer role in its Claude Console organization.

Exporting OpenTelemetry traces from the Claude API starts with adding a destination, the record of where spans go and how the API authenticates there. Three things are needed:

1. **The admin role** in the Claude Console organization. Admins add and change destinations. The contractor's developer role lets him view them, so he needs admin or an admin's help.
2. **An OTLP/HTTP endpoint** that accepts protobuf encoding at an HTTPS URL on port 443.
3. **Credentials for that endpoint**, such as an API key.

With all three in hand, an admin can fill in the destination form in the Console.